**Making Macs use a chosen proxy for Claude Desktop on 3P**

On a Mac running Claude Desktop 1.44121.1 or later, an administrator overrides the OS proxy settings for Claude Desktop on 3P with a key and a string value in the configuration profile. Restarting the app afterward applies it. These two lines route traffic through `proxy.example.com` on port 8080:

```xml
<key>egressProxyUrl</key>
<string>http://proxy.example.com:8080</string>
```

They belong in the profile's payload named `com.anthropic.claudefordesktop`.